A progress bar needs two numbers from the server: how much work is done and how much there is in total. A tool written with the Python SDK for the Model Context Protocol (MCP) sends that pair to the client by awaiting `context.report_progress()` on its `Context` argument, with the current value first and the total second. A research tool could report 20 of 100 before gathering sources and 70 of 100 before generating its report:

```python
await context.report_progress(20, 100)
sources = await do_research(topic)
await context.report_progress(70, 100)
results = await generate_report(sources)
```